**Our laptops already have an MDM policy and a `managed-settings.json` for Claude Code. If we add the Claude apps gateway, which one wins?**

The gateway does. Settings it delivers rank first on a device that also has an MDM-delivered policy or a local `managed-settings.json` file. Don't expect the sources to simply combine: when the gateway delivers settings, Claude Code by default ignores most keys in the local ones.

Some keys are exceptions, because Claude Code reads them from every admin source. Examples include the sandbox lock keys, `forceRemoteSettingsRefresh`, and `env`. For other settings you rely on locally, such as deny rules and hooks, copy them into the gateway policy.